**Tool config or filesystem config?**

Question: Ops person, new to Claude Managed Agents. An agent in our self-hosted sandbox should see a `read_only` memory store exactly as downloaded for the whole run. Do I enforce that in the agent setup or at the mount level?

Answer: In the agent setup. With `access: "read_only"`, the `write` and `edit` tools already refuse changes in the store's directory. Close the remaining routes this way:

1. Disable the `bash` tool for that agent.
2. Give it no custom tools or MCP servers that write to the sandbox's filesystem.

Avoid the mount approach. A read-only volume at the store's path puts a directory there, and the worker fails the work item if anything already exists at that path. The feature is in beta.